Sam, a paralegal who works without a mouse, is typing in a document beside his Claude conversation. He presses Tab to move on, and his bullet point indents instead.

In the text of a Claude Docs doc, Tab behaves as in a word processor: it indents a list item, moves to the next table cell, or moves between the title and the body. It doesn't leave the text.

Escape does. If the formatting toolbar or another pop-up is showing, the first press closes it, so Sam presses Escape again. Focus moves to the doc tabs button at the start of the doc's toolbar (doc tabs are the doc's notebook-like sections). In a view-only or comment-only doc with the doc tabs list shown beside the text, there's no button, and focus moves into that list instead. Continuing to press Escape reaches the artifact panel.